**Q: I assume that in a Zoom App, calls from the frontend to my own server have to be tunneled through the Zoom SDK. Correct?**

No. The architecture diagram in the partner-built Zoom plugin's Zoom Apps reference (Anthropic's knowledge-work-plugins repository) shows the frontend reaching its own backend with an ordinary web request:

```javascript
fetch('/api/data')
```

The `@zoom/appssdk` SDK is the path to the Zoom client's meeting, user and UI APIs, and the diagram draws the backend connection separately. That backend is shown as Express/Node.js, and the diagram gives it four jobs: OAuth token exchange, REST API calls, business logic and token storage.